A ticketing platform's engineer is reinstalling the Kubernetes deployment that lets claude.ai reach its events database. The team's runbook starts every install by creating a new root authority and registering it.

That habit spends a scarce slot. An MCP tunnel in Claude Enterprise has two places for certificate authorities (CAs), and each new CA occupies one. With the "Your own server certificate" option, check first for a CA that was created for this option and is active on the tunnel. If there is one, use its `ca.crt`, and skip both creating a CA and adding it to the tunnel with an Owner.

The other work remains: issue `tls.crt` and `tls.key` directly from the existing CA, check the server certificate, set `serverCertSecret: tunnel-tls` in `values.yaml`, and create the `tunnel-tls` Secret.